**Can I generate the approval link for Claude linked billing once, save it, and reuse it whenever the customer clicks "Connect"?**

That won't work. The `request_uri` that you get from a pushed authorization request in Claude Platform OAuth linked billing (beta) has two limits: it expires 10 minutes after you create it, and it works a single time.

A customer who opens an expired or previously used one sees an error on the approval page, and the browser isn't sent back to your app. Since there's no redirect, your server gets no callback telling you about the failure. Make a fresh pushed authorization request for each attempt, including when someone returns to your product without a callback.